The launch price of Claude Sonnet 5, $2 per million input tokens and $10 per million output tokens, was announced as introductory pricing through August 31, 2026. Anthropic has since made it the model's standard price. An increase to $3 input and $15 output per million tokens had been scheduled for September 1, 2026, and that increase will not occur, so the $2/$10 rates for Claude Sonnet 5 continue past the original end date.